**Pre-flight checklist for a first call from C# or Go**

Work down this list before sending a request to Claude Models on Google Cloud (Anthropic managed), which is the Claude API run by Anthropic with access and billing handled by Google Cloud.

*The account*

- [ ] The Google Cloud project has an active subscription.
- [ ] Setup of the project's Anthropic organization is complete.

*The caller*

- [ ] The identity that will make the calls, whether a person's Google account or a service account, has been granted `roles/claude.user`. The grant is made on the project.
- [ ] Application Default Credentials exist for that same identity. The role and the credentials are separate requirements, and a call needs both.

*The identifiers*

- [ ] You know the project ID.
- [ ] You know the workspace ID, the value beginning with `wrkspc_` that identifies a workspace in the Anthropic organization.

*The tools*

- [ ] The gcloud CLI is installed, if this is local development.
- [ ] The SDK package for your language is installed.

For the last item, a C# project adds one package and uses the class `AnthropicGoogleCloudClient`:

```bash
dotnet add package Anthropic.GoogleCloud
```

A Go module fetches the `googlecloud` package from the `v2` module path and creates the client with `googlecloud.NewClient()`:

```bash
go get github.com/anthropics/anthropic-sdk-go/v2/googlecloud
```

Both the C# client and the Go client for Claude Models on Google Cloud (Anthropic managed) are in beta.